By default, one dynamic workflow run on a self-hosted Claude Managed Agents server has up to 64 agents at a time, with further agents waiting, and all the runs in a session together have up to 128. The per-run figure comes from `workflows.max_live_threads_per_run` (`CMA_WORKFLOWS__MAX_LIVE_THREADS_PER_RUN`), and the session-wide figure comes from `workflows.max_live_threads` (`CMA_WORKFLOWS__MAX_LIVE_THREADS`). Either accepts values from `1` upward. Going above `128` requires `store.backend: postgres`, which allows up to `2000`; under `memory`, `128` is the top, so the session-wide default is already at its maximum there.